A developer building a language-practice app on Windows has written a class that produces speech audio, and now needs session participants to hear it as if it came from a microphone. The "Send Raw Audio" example for the Windows Video SDK, part of the Zoom plugin in anthropics/knowledge-work-plugins, registers such a virtual microphone in four steps. It fetches the audio helper and returns if that is null, creates a `VirtualMic` (the example's class implementing `IZoomVideoSDKVirtualAudioMic`), hands it to `setExternalAudioSource()`, and starts audio.

```cpp
IZoomVideoSDKAudioHelper* audioHelper = sdk->getAudioHelper();
if (!audioHelper) return;

VirtualMic* virtualMic = new VirtualMic();

ZoomVideoSDKErrors err = audioHelper->setExternalAudioSource(virtualMic);
if (err != ZoomVideoSDKErrors_Success) {
    std::cout << "setExternalAudioSource failed: " << err << std::endl;
    return;
}

audioHelper->startAudio();
```

The final call matters, because `startAudio()` is what triggers the mic's `onMicStartSend` callback.